A provisioning policy for Claude Platform on AWS workspaces consists of a single `Allow` statement with five actions and no inference rights:

```json
{
  "Version": "2012-10-17",
  "Statement": [
    {
      "Effect": "Allow",
      "Action": [
        "aws-external-anthropic:CreateWorkspace",
        "aws-external-anthropic:GetWorkspace",
        "aws-external-anthropic:ListWorkspaces",
        "aws-external-anthropic:UpdateWorkspace",
        "aws-external-anthropic:ArchiveWorkspace"
      ],
      "Resource": "*"
    }
  ]
}
```

Attach it to the CI/CD role that creates and manages workspaces. Keep the wildcard in `Resource`: two of the listed actions, `CreateWorkspace` and `ListWorkspaces`, are account-scoped, and a workspace ARN would have no effect on them.